`managedMcpServers` holds the managed Model Context Protocol (MCP) servers for Claude Desktop on third-party (3P), and the http servers within it are the ones that can take part in file transfers. A user can have Claude send a session's files to those http servers and save the files they send back. SSH and WSL sessions are the exception, since file transfers are not available in either. Anthropic announced the capability on December 16, 2026.